# Where do the request fields go in a wedding-toast generator?

A developer who usually passes options around as key-value maps is building a wedding-toast generator in Rust. She knows which model she wants, how long a reply may be and what to ask, but cannot see where those values belong.

In the Anthropic Rust SDK, which is in beta, a Messages request is assembled with a builder: a chain of method calls that starts at `MessageCreateParams::builder()` and ends at `.build()`. There is one method per parameter:

```rust
let params = MessageCreateParams::builder()
    .model(Model::ClaudeOpus5_6)
    .max_tokens(1024)
    .messages([MessageParam::user("Write a toast for two keen hikers.")])
    .build();
```

The model is the typed value `Model::ClaudeOpus5_6`, and the user's turn is made with `MessageParam::user(...)` inside an array. If she drops a required parameter from the chain, the program does not compile. The finished `params` goes to `client.messages().create(params).await?`.